A hiking-trail guide has been live for a year, and its developer expects that adding the company's own key to the app's workspace will bring everything stored there under that key.

It won't. On Claude Platform on AWS, a customer-managed encryption key (CMEK) is an AWS KMS key attached to a workspace, and data the workspace already holds stays under Anthropic's key after the attachment. A new workspace is the ideal target for that reason.

An existing workspace can still be used, within two limits: it must not have a key attached yet, and it can't be the Default Workspace. If the trail guide's workspace passes both checks, the developer may attach the key there and accept that the past year's data remains under Anthropic's key. Otherwise, he picks a different workspace, preferably a fresh one.